**Most of our input tokens are prompt cache reads. When we go from Claude Opus 4.5 to Opus 5.6, does that discount carry over unchanged?**

It gets deeper. A prompt cache read is priced as a share of the model's base input price, and the share varies by model:

- 10% on Claude Opus 4.5
- 5% on Claude Opus 5.6, Opus 5.5, Sonnet 5.6 and Sonnet 5.5
- 2.5% on Claude Fable 5.2, Mythos 5.2, Fable 5.1 and Mythos 5.1

In dollars, Claude Opus 4.5 charges $0.50 per million cached tokens read, a tenth of its $5 input price. Claude Opus 5.6 takes 5% of a $4 base, which works out to $0.20 per million tokens.